Every shop in a bakery franchise triggers its ingredient-forecast session at closing time. One helper halts with a message about a rate limit, and the developer's handler immediately tells the agent to carry on.

Claude Managed Agents limits how much all of an organization's sessions do each minute, so the shops' sessions share that cap. It reaches workflow runs, the executions of agent-written programs in dynamic workflows (beta), whose agents work in session threads. A thread that meets the cap stops, and a `session.error` whose message names a rate limit appears on that thread's own stream.

The handler should wait a minute before asking the agent to continue. Sessions with async tools behave differently: there the server retries a tool call that meets this cap instead.